Release channels, the Stable or Latest choice that controls which Claude Desktop version arrives on update, are available on all plans in Claude for Mac and Claude for Windows. They need version 4.29.0 or later. They aren't offered on Linux, on Microsoft Store installs, or on computers where the IT team has set any Claude policy. On such a managed computer the setting doesn't appear and the app follows Stable, even if Latest was chosen earlier. With Claude Desktop on a cloud provider, the setting is also absent and the IT team sets the channel.